**Q: Everyone here signs in to Claude Desktop with Enterprise accounts. Why aren't the server-managed settings from our admin console showing up in Cowork?**

Cowork in the Claude Desktop app runs its sessions on Claude Code, but in a Cowork session Claude Code never fetches server-managed settings from the claude.ai admin console. Signing in with a Team or Enterprise account doesn't change that.

Which policy applies depends on where the session runs. For a Cowork session on the user's own machine, Claude Code by default reads that device's MDM or OS-level policy and its managed settings file (`managed-settings.json`), so deploy your policy through one of those. Sessions in a full VM sandbox and remote Cowork sessions are different, because they have no device policy to read.